When a car-maintenance assistant asks to add an oil change to a service log that was never created, the app's handler sends back an empty string. Nothing in that reply signals that the write failed.

A handler for the Claude memory tool runs the file commands that Claude requests, and it reports a failure through the `tool_result` block. It echoes the request's `tool_use_id`, puts the error message in `content`, and sets `is_error` to `true`. For an `insert` into a missing file, the result looks like this:

```json
{
  "type": "tool_result",
  "tool_use_id": "toolu_01C4D5E6F7G8H9I0J1K2L3M4",
  "content": "Error: The path /memories/service_log.txt does not exist",
  "is_error": true
}
```

Each command has its own error messages. A developer who has implemented the text editor tool will recognize the approach, since the two tools use similar error-handling patterns.